**Inviting many people to a private Claude project**

*I have twenty colleagues to bring into a private Claude project. Is there a faster way than one at a time? And will they see my chats?*

You can add them all at once. On Claude Team and Enterprise plans, click "Share" to the right of the project name. In the window that opens, enter people from your organization by name or email address, or paste a whole list of email addresses into the "Add people or groups" field. Then pick a permission level, either "Can view" or "Can edit." Your colleagues receive the project and its knowledge base. Your chats stay private unless you decide to share them.